The general counsel of a regional restaurant chain expects any dispute over its new name to land in the Sixth Circuit and asks which legal test a first review should use. The `/ip-legal:clearance` trademark skill in Anthropic's claude-for-legal repository covers circuits beyond the Federal, Second and Ninth by having Claude walk through each circuit's named multi-factor confusion test. Its examples are *Frisch's Restaurants* in the Sixth Circuit, *Scotch Whisky Association* in the Seventh and *Lapp* in the Third. Claude picks the test based on where the user plans to enforce, taken from the plugin's practice profile; it uses the TTAB if the immediate forum is registration, and the primary commercial forum otherwise. The skill requires Claude to note its pick in the output, so the reviewing attorney can see which test was applied.